**Q: I gather that in anthropic-sdk-java I shouldn't add baseline entries for my own new code, or pull fields out of raw JSON when an accessor exists. Is that accurate?**

Both points are accurate. The repository-specific rules in the REVIEW.md of the Anthropic SDK for Java flag as Important a new entry in `config/detekt/baseline-*.xml` for code the diff adds. They also flag a field read by name out of a `JsonValue` when a generated accessor returns that field. The rule names three routes for such a read: `_json()`, `asObject()` and `JsonValue.from(model)`. It applies on the condition that a generated accessor returns the field, and in that case the by-name read is what the reviewer reports.